On the 24th of the month, a service that writes recaps of amateur football matches begins failing every call to Claude with HTTP 429. The developer restarts the workers, waits an hour, and tries again the next morning with the same result.

If the cause is the tier's spend cap, waiting a few hours won't help. On Claude Platform on AWS, the Start, Build, and Scale usage tiers each have a cap on spending for the calendar month. Once the organization's usage reaches it, requests fail with HTTP 429, and retries keep failing until 00:00 UTC on the first of the next month or until the organization moves to a higher tier.

To be back before the weekend fixtures, the developer should request a higher tier, for example with **Request higher limits** on the Claude Console **Rate limits** page.